**Q: I'm stuck logging in to Claude. Sometimes the text code never shows up, and once it got rejected. What should I try?**

For a two-step verification code that's missing or failing at sign-in, work through three checks:

- **Your phone:** confirm it can receive text messages. The sign-in screen shows the last two digits of the number Claude texted.
- **A fresh code:** click "Send a new code." If that option isn't shown, click "Use a different email" or "Start again" and sign in once more.
- **On-screen messages:** follow whatever appears under the code box, such as "That code didn't match. Check it and try again."

If you can't receive texts at that number at all, Support can't sign you in without a code.